Claude's memory setting determines whether monthly recaps, the usage summaries on the Reflect page for Free, Pro, Max and Ultra plans, are visible. Turning memory off hides the recaps already stored but does not delete them. Removing them is a separate step: use "Delete stored reflections" on the Reflect page, which works with memory on or off.